Carvana's customer verification team wired Claude Tag into the Slack channel where its software releases and errors already land. Claude Tag automatically checks every release against a baseline from the hour before it shipped, comparing errors, warnings, and log volume without anyone asking. The comparison logic lives as a skill in the team's own repo, next to the runbooks and the notes for each alert. Anthropic's case study says knowledge that used to sit with a couple of senior engineers is now in version control.